**My Inference hooks server still receives file frames, but the file bytes vanished after a colleague briefly disabled file checking. What broke?**

Nothing broke; one switch was reset. For file checks (beta) in Claude Enterprise's Inference hooks, **Check files** sends a file frame to your AI security server for each covered file, and **Send file content** adds the whole file to that frame. Turning **Check files** off automatically turns **Send file content** off as well. Turning **Check files** back on restores the frames but leaves **Send file content** off.

Open the Inference hooks settings page, turn on **Send file content** again, and confirm. The switch then saves on its own, and the change needs about a minute to reach every Anthropic server.